Each eval result in a Claude cost search decides where the next run happens. Clearing the quality floor makes that model tier and effort pairing the one to beat, called the incumbent, with cost c*, and sends the search to a smaller tier. Missing the floor keeps the tier fixed and sends the search to higher effort. From the first success onward, only pairings whose projected cost is below c* are eligible in either direction. These are the pass and fail moves of the model × effort cost walk.